The Excel Demo is a demonstration desktop application from Anthropic, kept in the `excel-demo` folder of the Claude Agent SDK demos repository. It is built with Electron and powered by Claude and the Claude Agent SDK, and it showcases AI-powered spreadsheet work of three kinds: creating spreadsheets, analyzing them and manipulating them. Anthropic intends the Excel Demo for local development only. It should not be deployed to production, and it should not be used at scale.